**`axt-verify events FILE` and kept exports**

`axt-verify events FILE` accepts Access Transparency events exported from the Activity Feed and proves, at any later date, that those copies are still committed in Anthropic's transparency log (beta) under its current checkpoint. The command does not re-read the feed. Your kept export therefore has a second use, as the reference against which you compare a later re-export of the same range.

```bash
axt-verify --org 25f6429a-3293-49bf-afed-cb312911554b events FILE
```